A gym wants a chat coach that can use what a member said earlier in the session, starting with their name. Since the Claude Messages API is stateless, the developer keeps the history in the application, unless she adopts a message thread.

With the Anthropic Python SDK, she holds one `messages` list. Each turn appends the user's text, sends the whole list, and appends the reply.

```python
import anthropic

client = anthropic.Anthropic()
messages = []

def send(user_message):
    messages.append({"role": "user", "content": user_message})
    response = client.messages.create(
        model="claude-opus-5-6",
        max_tokens=16000,
        system="You are a helpful assistant.",
        messages=messages,
    )
    assistant_message = next(
        (b.text for b in response.content if b.type == "text"), ""
    )
    messages.append({"role": "assistant", "content": assistant_message})
    return assistant_message

send("My name is Alice.")
send("What's my name?")
```

The second request contains the first exchange, which is why `claude-opus-5-6` can answer "Alice".